**Deploy policy on the device to govern local Cowork**

A Team or Enterprise administrator who configures Claude Code policy only in the claude.ai admin console leaves one surface without it, because Claude Code skips the fetch of server-managed settings there regardless of account type. That surface is Cowork in the Claude Desktop app, whose sessions run on Claude Code. To cover sessions running on a user's own machine, put the policy in the device's MDM or OS-level policy or in its managed settings file, both of which Claude Code reads by default in that case.